A bike shop owner has just finished setting up the iMessage plugin for Claude Code on the shop's Mac and wants the quickest test that it works, without editing any list of permitted senders. He can simply iMessage himself from any device. The text reaches the assistant immediately, because self-chat, a conversation with yourself, always bypasses the plugin's access control.

One more step waits on the Mac. The first outbound reply triggers a macOS **Automation** permission prompt that reads "Terminal wants to control Messages", and he needs to click OK. The plugin sends through Messages.app using AppleScript, so that permission concerns the sending side. It is separate from the Full Disk Access that lets the plugin read `chat.db`, the Messages database.